Both `not available for HIPAA-configured organizations` and `does not support async tools` are Claude Messages API 400 errors with a shared fix: turn the async calls into ordinary calls that each have one final result, and remove the wait tool from `tools`. The first arises because async tools aren't available to an organization that has HIPAA readiness enabled. The second concerns the request's model, so it has another remedy, which is to move to a model that supports async tools. Removing the wait tool invalidates the prompt cache from the start.